**Hobby project, small wallet. Claude Opus 4.6 at $5 / $25 stings, but I really need the big context window. Options?**

Two current models cost less and keep the same limits. Claude Sonnet 5.6 is $2 input / $10 output per million tokens, with a reliable knowledge cutoff of October 2026. Claude Haiku 5.5 starts from $0.10 / $0.50, with a June 2026 cutoff; note that this is a "from" price. Each has the 1M-token context window and the 128K max output (the synchronous Messages API limit) that Claude Opus 4.6 has. One default differs: the effort parameter, which steers how much the model thinks, defaults to `medium` on the Claude API for both, while Claude Opus 4.6 defaults to `high`.